**Q: The new install for our MCP tunnel's certificate option change is up and the stack looks healthy. Safe to kill the old one?**

Wait for the tool call test. On a Claude Enterprise MCP tunnel, continue to the removal phase only when the second install passes the tool call test on the setup page. That gate covers moving any added hosts as well as removing the first install.

A healthy-looking stack is weak evidence here: the proxy can't detect a server certificate that the tunnel doesn't trust, so the stack can look fine while each request fails. The exception to this order is the early-removal case, where the first install had to be removed before the second was set up.